**Q: I thought the Anthropic Python SDK normalizes URLs before my browser driver's `navigate` gets them. Can I hand `input.url` straight to the browser?**

Not safely. In `browser_toolset_20260801`, `navigate` receives `input.url` exactly as the model wrote it. The value may be a bare `example.com`, or one of the words `back`, `forward` or `reload`, which your driver has to handle.

Read the address the same way your `url_policy` (your check on each `navigate` address) reads it, so that the address you check and the address you open match. When there is no scheme, add `https://`. Refuse every other scheme that you don't mean to open, such as `javascript:`, `view-source:`, `data:` and `file:`.